Claude Approvals, the Claude Ship beta agent that applies a team's approval policy file to pull requests, has no base charge. Two parts of a policy can still produce costs. Classifiers in a policy are billed on the tokens they use. A policy that uses Claude's review triggers a billed Code Review, and this holds even in observe mode.